**Q: I keep seeing a "Data Engineering" plugin mentioned for Claude. What is it actually for?**

Data Engineering is a plugin listed in the Claude plugin marketplace at claude.com/marketplace/plugins/data-engineering. It covers three areas of work: exploring a data warehouse, authoring pipelines, and managing Apache Airflow. The point of the plugin is to put all three directly inside your coding workflow. Its marketplace tagline sums this up as "warehouse exploration, pipeline authoring, Airflow integration," and the listing calls it a comprehensive data engineering plugin.